Cost became a worry for one presentation company as the viral growth that followed its March 2023 launch kept scaling. According to Anthropic's customer story, that concern, together with Claude's state of the art performance, made the team take an interest in Claude and its cost-effective pricing. The team's next step was to compare its existing language model solution with a Claude model in an A/B test. The company was Gamma, and the model it chose to test was Claude 3 Haiku.